Paths written in `.claude/settings.local.json`, Claude Code's personal project settings file, are not resolved against the repository root, even though Claude Code often keeps the file at that root. A permission rule that starts with `/` anchors at the session's primary working directory, and so does a relative sandbox path. The file's location on disk and the anchor for these paths are therefore two separate things.